Spending controls for Claude usage credits, the pay-as-you-go credits for use beyond Pro, Max, and Ultra plan limits, come in three forms. The monthly spending cap sets the most a subscriber will spend on usage credits each month. Auto-reload, available only on the web, automatically purchases additional credits when the balance drops below a threshold the subscriber sets. Usage alerts send notifications when the subscriber approaches usage credit limits.